**Q: What does Arcjet's `add-request-protection` skill do, and is it still current?**

The `add-request-protection` skill belongs to the Arcjet plugin in the Claude marketplace. It adds security protection to a server-side route or endpoint, and its description names four features: rate limiting, bot detection, email validation and abuse prevention. It is no longer current. The listing marks it deprecated and directs users to the `arcjet` skill instead. For route protection, the `arcjet` skill lists HTTP routes among the places it adds Arcjet security protection, and it covers rate limiting, bot detection and email validation, along with prompt injection.